# Code review: a guardrailed cross-account Bedrock upstream in the Claude apps gateway

A teammate proposed this upstream for `gateway.yaml`, the file that configures the Claude apps gateway:

```yaml
upstreams:
  - name: bedrock-isolated
    provider: bedrock
    region: us-east-1
    auth: {}
    guardrail:
      id: gr-abc123
      version: "1"
      guardrail_trace: true
    assume_role:
      role_arn: arn:aws:iam::222222222222:role/claude-gateway-bedrock
      external_id: 90210555
```

**Move `guardrail_trace`.** It belongs beside the `guardrail` block at the upstream's level. It is false by default and needs Claude Code v2.1.314 or later on the gateway server. After a restart, a developer resends the blocked request and the operator finds its `guardrail.trace` event in the audit log.

**Quote `external_id`.** An all-digit value must be quoted. The key is optional, is sent as the external ID on every `sts:AssumeRole` call, and is set when the role's trust policy requires one.

**Check the role's permissions.** `role_arn` accepts an `arn:aws:iam::` or `arn:aws-us-gov:iam::` ARN. The role needs the Bedrock permissions this upstream uses, including `bedrock:CountTokens`. Since the upstream sets `guardrail`, it also needs `bedrock:ApplyGuardrail`.

**Decide on `session_name`.** Left unset, all requests use one session named `claude-apps-gateway`. Setting it to `email` or `sub` gives each developer a separate session. `assume_role` itself needs Claude Code v2.1.281 or later.

**Warn client authors.** On an upstream that sets `guardrail_trace`, a `/v1/messages` request whose body includes an `amazon-bedrock-*` field gets a 400.

The corrected keys:

```yaml
    guardrail:
      id: gr-abc123
      version: "1"
    guardrail_trace: true
    assume_role:
      role_arn: arn:aws:iam::222222222222:role/claude-gateway-bedrock
      external_id: "90210555"
```